Someone looking for general help with the Model Context Protocol (MCP) should know that the project's real-time chat space was not set up for that purpose. Its intended users are the people who contribute to MCP. That space is the MCP Discord server, and the boundary between contributor discussion and general support is written into SEP-994, dated 2025-07-17.